**I added `Skill(mcp__docs__*)` to `allow`, but Claude Code hasn't approved the skills from the `docs` server in our `.mcp.json`. Allow rules work for any MCP server, don't they?**

Not this one. In the `allow` list, `Skill(mcp__docs__*)` approves all versions of the skills from the MCP server named `docs`, but it works only for servers you added at user or local scope and for managed servers. It doesn't work for `.mcp.json` servers, connectors, or plugin servers.

Placement matters as well: the rule belongs in user settings or managed settings, and it requires Claude Code v2.1.331 or later. Since it approves every version and a server can change its skills at any time, use it only for a server you trust.